Testers of a Unity social hangout app report that after leaving a video room and coming back, every notification fires twice. The engineer on the bug also has a deployment update scheduled for next week.

Both concerns fall under the cleanup and upgrade check in the Video SDK Unity runbook, a file of the partner-built Zoom plugin in Anthropic's knowledge-work-plugins repository. For a Zoom Video SDK Unity app, the runbook says to leave or end the session and release helper/client resources. It also says to remove listeners, the handlers registered for SDK events, to avoid duplicate callbacks on rejoin. That matches the doubled notifications, so he checks whether his leave path removes them.

For next week's work, the runbook says to re-check SDK version compatibility before deployment updates.